**Throwing away conversations that were still fine**

A meal-planning app runs its recipe agent on a self-hosted Claude Managed Agents server, with model calls going through a gateway that takes short-lived tokens. The app's code discards a session and starts a new one whenever a turn fails, so users lose their thread each time the token service has a brief fault.

That workaround is unnecessary for this failure. Under the `oauth_exchange` credential supplier, the server depends on two services for each token: the assertion callback that you build and your OAuth token endpoint. If either one fails, the turn ends with a `session.error` event of type `model_request_failed_error`, and the session stays usable. The app can keep the session and continue in it.

To learn what went wrong, search the server log for a line that contains `credential supplier failed`. That line holds the reason.